A trivia app's question-bank builder crashed with a missing-key error. It adds a job to its table on the "running" event, and a "paused" event turned up for a job it had never recorded.

Claude Managed Agents (beta) allows this order. When a session hits its budget, a model request already in flight can still start a dynamic workflow run, the agent's multi-thread job. That run might get `workflow_run.status_idle` as its first status event, with no `status_running` before it. A run can also pause and resume more than once, the two events alternating.

The table should accept either event at any point. In Python:

```python
def record(states, run_key, event_type):
    if event_type == "workflow_run.status_running":
        states[run_key] = "running"
    elif event_type == "workflow_run.status_idle":
        states[run_key] = "paused"
```

Assigning instead of updating an existing row handles both the idle-first start and repeated pauses.